**Request headers a Claude Code gateway forwards unchanged**

`anthropic-version` and `anthropic-beta` are the two request headers that an LLM gateway serving Claude Code should pass to the upstream provider without modification. Three more depend on the setup:

* `anthropic-workspace-id`, when the upstream is the Claude Platform on AWS
* `Authorization`, when the gateway authenticates to Anthropic with the developer's claude.ai login and not a key of its own
* `X-Amzn-Bedrock-*`, including the Guardrail headers, when the upstream is the Amazon Bedrock Invoke API